**When I'm working on a mobile app with the Expo connector added to Claude, can the agent look things up in Expo's docs, or do I have to paste them in myself?**

The agent can look them up. Docs is one of the key features of the Expo connector on the Claude marketplace, and it lets the agent search and read the latest Expo documentation. Both actions are covered: searching to find the relevant material and reading it once found. The feature sits in the same connector as the cloud builds, Expo workflows and device testing, so the agent can consult the latest Expo documentation while doing that work.